**`503` on a `POST` that sets project tags. Did it go through or not? And is `429` handled the same way?**

It may have gone through. After a `503` error on a `POST` request to the Claude Admin API for project tags (beta, header `ce-project-tags-2026-10-09`), the change might already be in place. Send the request again regardless, since a repeat leaves the same result. Resending is also the response to a `503` error on other requests.

A `429` error adds a waiting step. Read the `retry-after` header, wait for that number of seconds, and then send the request again. For example, a `retry-after` value of `30` means pausing for 30 seconds before the next attempt.